**Q: Do I have to list a Claude Managed Agents session's events twice, once for my messages and once for the agent's, and merge them myself?**

One call does it. `ant beta:sessions:events list` accepts `--type` more than once, and each occurrence names one event type to include. Your messages are `user.message` events and the agent's replies are `agent.message` events, so name both:

```bash
ant beta:sessions:events list \
  --session-id session_01JZCh78XvmxJjiXVy3oSi7K \
  --type user.message \
  --type agent.message
```

Run it once the agent has replied and you get the messages from both sides. In a terminal, `ant` list commands open an interactive explorer by default, which `--format auto` overrides.